**Migration memo: carrying workflow sizing from Docker Compose to Kubernetes**

Our self-hosted Claude Managed Agents installation is moving from Docker Compose to Kubernetes. This memo covers one item, the CPU and memory that we provide for dynamic workflows. That beta feature lets an agent write a script that starts many agents and combines their results, and the server runs the script in the background as a workflow run.

*What stays the same.* The recommended amounts do not depend on the deployment type. Our runs regularly come near 128 workflow agents at once, the most that one server runs with `scheduler.max_concurrent_turns` at its default. For that load, the recommendation is 4 vCPUs and 8 GiB of memory. We also use the Files API, which adds 1 GiB and brings memory to 9 GiB. The amounts are per server, so they are not a total to divide among servers.

*What changes.* The place where the capacity is provided is different:

| | Docker Compose (old) | Kubernetes (new) |
|---|---|---|
| Where sizing happens | The host | The server values file, under `server.resources` |
| 4 vCPUs | Host CPU | `requests.cpu` |
| 9 GiB | Host memory | `limits.memory` |

On Docker Compose we met the recommendation by choosing a large enough host. After the move, the numbers have to be written into the server values file. Note that the two keys sit in different groups: CPU goes under `requests`, and memory goes under `limits`.

*File mix-up to avoid.* The server values file holds the resource sizing. Workflow settings such as `workflows.max_agents_per_run`, which caps how many agents each new run can start, belong in the settings file.